**Questions and answers: portfolio work in Claude with the wealth management plugin, MSCI and LSEG**

*Which of Anthropic's own Cowork finance plugins is meant for advisors?*
The wealth management plugin, introduced in Anthropic's "Cowork and plugins for finance" announcement. It helps advisors analyze portfolios, spot drift and tax exposure, and produce rebalancing recommendations at scale.

*How does index data reach Claude?*
One route is the MSCI connector, an MCP connector that gives Claude direct access to an institutional data platform. Through it users can reach MSCI's proprietary index data and gain insights into the performance, exposures, constituents and methodologies of indexes.

*Where is the MSCI connection set up?*
Users go to the connector directory in Claude's settings, which also serves FactSet and other enterprise data sources. Admins can authorize connections there and bundle them into plugins for their teams.

*Does any partner plugin support rebalancing?*
Yes. The LSEG plugin, which LSEG built as a partner, gives financial professionals direct access to LSEG's market data and analytics from within Claude, and rebalancing portfolios with current cross-asset pricing is one of its listed uses.

*What else is the LSEG plugin for?*
Users can build DCF (discounted cash flow) models with live yield curves, draft morning notes with real-time news and analyze deals with actual financing economics.

*Can anyone use the LSEG plugin?*
It is available for users with active LSEG data entitlements.